The operations manager at a free clinic, Hannah, has told staff to stop using their new Claude Team seats altogether because the clinic is covered by HIPAA and she fears a patient record will get pasted in. A narrower rule fits. On the Claude Team plan, a HIPAA-covered organization should keep protected health information (PHI) out of Claude entirely, because the Business Associate Agreement that PHI requires isn't available on Team. Staff can use Claude for everything else, such as grant writing, board reports, policies and de-identified program summaries. Hannah can reopen the seats for that work with the PHI ban stated plainly. If PHI is central to the work the clinic wants help with, she should contact Anthropic's sales team about Enterprise, where the HIPAA-ready configuration is offered.